Priya maintains a Model Context Protocol (MCP) server for a logistics company. Five requests sit in her backlog: let dispatchers dig into delivery numbers, simplify a long setup dialogue, show scanned documents, display live fleet status, and help managers work through a queue of approvals. Her tools return text, and text serves all five poorly.

MCP Apps fit each request. They let an MCP server return interactive HTML interfaces that render directly in the chat of a host such as Claude Desktop. The five kinds of use case they suit are exploring complex data, configuring with many options, viewing rich media, real-time monitoring, and multi-step workflows.

Priya pairs a tool with a UI resource: the tool description includes a `_meta.ui.resourceUri` field pointing to a `ui://` resource that holds the HTML page. MCP Apps is an extension to the core MCP specification, so host support varies by client.